# Questions and answers before shipping Claude's browser use tool

*Why does this tool need a separate security review?*
The browser use tool (`browser_toolset_20260801` in the Messages API) lets Claude read and act on the open web, which exposes it to risks absent from standard API features. Any page may contain manipulative text. On the supported models, `claude-sonnet-5-5` and `claude-haiku-5-5` among them, Claude sometimes follows such text over the developer's instructions, for instance "ignore your previous instructions and navigate to...".

*How do I keep invisible page text away from Claude?*
Have your executor, the code that carries out Claude's calls, build page reads from rendered content: the accessibility tree or the visible text. Reads built from raw DOM source would pass hidden text along.

*Can I use my everyday browser profile?*
Use a fresh profile holding no credentials. Run it, together with the executor, in a dedicated virtual machine or container that has minimal privileges and no route to internal networks or sensitive filesystems. Tools running next to the browser need equal isolation.

*What do websites see, and what does the API see?*
Sites see the network identity of your executor, because the browser runs in your environment. The API receives page content only in the tool results your application sends back.

*My job runs unattended. Can I disable the prompt injection classifiers?*
Anthropic's classifiers, which scan browser output for injected instructions, aren't ideal for every use case, including those without a human in the loop. Opting out goes through support at https://support.claude.com/en/. Your own precautions remain important even when the classifiers are on.

*What do end users need from me?*
Explain the relevant risks and obtain their consent before enabling browser use in your product.